**Would backing off help when a transcript page is "too large to read"?**

*I figured the server was busy, so I wait a minute and send the identical call again.*

Stop resending it. That response is a 400, and the Claude Compliance API marks it with `transcript_page_read_limit_exceeded` in `error.details.error_code`. It comes from the local session messages endpoint, for a page of a very large session. Local sessions are the ones that run on users' machines, while remote sessions run in the cloud.

The error concerns the size of that transcript page, and it can appear even when every parameter you sent is valid. The same request should not be sent again, so route this code out of your retry path and handle it as its own case.